`mcpScheduledTaskApprovalLifetimeDays`, as of Claude Desktop v6.28899.2 (2026-11-19), limited how far a person's "Allow for all tasks" reached. When the key was set to any value, including 0, that choice on a tool of a plugin's remote MCP server that Claude Code runs did not cover scheduled Cowork tasks. When the key was unset, the choice did cover them, unless `mcpPersistentAlwaysAllowEnabled` was `false`. A choice made while the key was set still doesn't cover scheduled tasks after the key is unset.